A platform administrator, Nomvula, notices that a developer has tunnelled the MCP Inspector web client's UI port to the internet to receive Events webhooks. The developer now asks to allow the tunnel's hostname so that he can open the interface from his phone.

She should refuse. A tunnel forwards the whole port, but with the default settings and `--web`, a request arriving under the tunnel's hostname reaches only the webhook receiver and `/healthz`. Adding that hostname to `MCP_INSPECTOR_ALLOWED_HOSTS` or `ALLOWED_ORIGINS` would serve the page and its API token to anyone with the URL. That token guards the `/api/*` routes of a Node server that can spawn processes on the machine.

Nomvula should also confirm that the Inspector was not launched with `--dev`, the flag that runs the Vite dev server, because it should not be used behind a tunnel.